Knitting charts reach a pattern-tracking app in two sizes: 800x600 crops and 1920x1080 tablet captures. Claude returns pixel positions for each stitch symbol, and the developer notices that markers line up on the crops and miss on the captures.

The Claude API reports positions in the image that Claude processes. An image within the model's long-edge limit and visual-token limit (one token per 28x28 block, rounding up) is not resized, so its coordinates apply directly. A larger image is downscaled first, and its coordinates need converting back.

This app calls a standard-tier model, meaning any model other than Claude 4.7 and later, with limits of 1568 px and 1568 tokens. The crop costs 638 tokens and passes untouched. The capture becomes 1456x819, so after clamping to that size, x is multiplied by 1920/1456 and y by 1080/819.